On Friday, a developer building a recipe-formatting agent for a meal kit startup created several agents and ran a dozen sessions against a trial server on the company's own infrastructure. The server restarted over the weekend, and on Monday everything was gone.

That is the expected behavior of self-hosted Claude Managed Agents when no database is attached. The server, `cma-server`, is responsible for storing agents, sessions, and each session's history. Without a database it holds that data in memory, and a restart erases it.

To keep data across restarts, the developer runs the server with a database. Self-hosted Managed Agents uses PostgreSQL 16 or later, so an older PostgreSQL instance doesn't meet the requirement. The startup runs and secures this database itself, as it does the server and the sandboxes.